Fatima wrote a nightly job that pulls vulnerability findings into her team's ticket tracker and skips any ID it has already seen. One morning the tracker holds dozens of fresh tickets for issues the team triaged months ago.

Her job reads from the Claude Security API, part of Claude Security, which is in beta for Claude Enterprise plans. Her projects were moved from the earlier version, retired on November 23, 2026. In the API, moved projects and findings have new IDs and are dated at the move, so a tool that imports findings may see them as new. Neither her stored IDs nor the dates will match the old records, and she needs to reconcile the duplicates in her tracker.

The job can also check project status: a paused project has the status `paused`, which is how moved projects with no active scan schedule arrived.